Kwame maintains tooling for a subtitle-editing product and would rather not request a dedicated admin secret just to try a script that sets up Claude project areas. He wonders whether the key issued under his own name will do.

It can, on two conditions. The Admin API workspace endpoints on Claude Platform accept a personal key or a service account key when it is scoped to the organization; the same kind of key scoped to a single workspace doesn't work. Second, the key carries only the permissions of the user or service account it belongs to. Organization scope grants nothing beyond that. Since only organization admins can create workspaces, Kwame's key creates one only if he is an organization admin. If he isn't, the script needs a credential such as a Console Admin API key or an access token with the `org:admin` scope.